**Pull request: make the channel sync job safe to rerun**

*Summary.* This change rewrites the Python job that pushes instructions to our support channel through the Claude Tag API, a beta API for Claude Enterprise organizations that configures Claude Tag (Claude answering mentions in Slack).

```python
import anthropic

client = anthropic.Anthropic()  # key comes from ANTHROPIC_API_KEY
claude_tag = client.beta.organization.claude_tag

connected = [w.slack.workspace_id for w in claude_tag.slack_workspaces.list()]

if "T01ABCD2EFG" in connected:
    channel = claude_tag.slack_channels.create(
        slack={"workspace_id": "T01ABCD2EFG", "channel_id": "C05HJKL6MNP"},
        settings={"instructions": "Answer in the language of the question."},
    )
    print(channel.id)
```

*What changed and why*

- The hand-written paging code is gone. The list response wraps workspaces in `data` beside a `next_page` field, and iterating over the Python result pulls in later pages automatically.
- The job compares `slack.workspace_id`, Slack's own ID. The old version read the `slws_` value in `id`, which isn't what channel setup takes.
- The `settings` object now contains `instructions` alone. When a channel is already set up, `create` overwrites the settings in the request and leaves the rest as they were, so a rerun touches nothing except the instructions.
- The job prints `channel.id`, a value like `slch_011CZkZmRt4vNq8sHbYw2KdX`. Later changes to Claude Tag settings must use this ID, and `C05HJKL6MNP`, which comes from the channel's details in Slack, is for the setup call.

*Notes for reviewers.* Any instructions already stored on the channel will be replaced on each run. Setup also gives the channel an API ID and saves its settings without adding Claude to the channel in Slack, so this job doesn't make Claude a member of the channel.